A per-tenant deployment of self-hosted Claude Managed Agents is a deployment with three dedicated parts: its own database, its own server API key, and its own workers, which are the programs that take work from the server and run the agent's tools in sandboxes. A deployment for one trust level is set up identically. When the deployments use a secret manager, a fourth step applies: keep each deployment's secrets apart from the others' inside that secret manager.